**I assumed "managed" means Anthropic runs all my tools, including my own order-lookup function. Is that right for Claude Managed Agents?**

Not for your own tools. In Claude Managed Agents (beta), built-in tools run automatically in the session sandbox, but a custom tool such as your order lookup is executed by your client. You declare the tool with JSON Schema. What changes compared with a Messages API agent is the trigger: the function no longer runs inside a request loop that inspects each response. Your client runs it when an `agent.custom_tool_use` event arrives from the session, and then replies with a `user.custom_tool_result` event.